**The recheck returned a third kind of answer**

A newsroom's deploy tool resends a Create a plugin request to learn whether its fact-checking plugin was stored. The code has branches for success and for `409 plugin_name_taken`, but the Claude Platform Plugins API returns something else.

Such a response is handled like any failed upload, according to its status:

- `400`, `401`, `403` or `413`: not stored, so fix the cause.
- `429`: not stored, so wait for `retry-after` and resend.
- Another `409`: almost never stored, so follow the endpoint's failure guidance.
- `404`: almost never stored. Check the IDs and other causes, and treat it as a `5xx` if none fits.
- `503` with `registration_pending`: stored, so run the registration again.
- Any other `5xx` or no response: possibly stored, so check again.

These meanings describe one request. SDK retries can hide earlier attempts.